**Our security team already runs a SIEM and DLP tooling. I've been told Claude Enterprise activity can flow into those rather than living in a separate silo. True?**

Yes, according to Anthropic. Claude Enterprise's visibility and logging features are audit logs, a Compliance API, OpenTelemetry, and an Analytics API. Anthropic says this visibility data feeds the DLP (data loss prevention), SIEM (security information and event management), and monitoring tools that an organization's security team already runs. The Compliance API gives programmatic access to activity logs, chats, files, and projects, and the Analytics API supplies aggregated adoption and engagement data.